An author who wants proprietary applications to be able to link with their subroutine library is directed away from the GNU General Public License, which does not permit incorporating a program into proprietary programs. The alternative named is the GNU Lesser General Public License, to be adopted after reading https://www.gnu.org/licenses/why-not-lgpl.html. This direction comes from the appendix of GPL version 3, reproduced in the third-party notices file of Anthropic's anthropics/skills repository.